Claude in Chrome can save a refined Google Drive organization prompt as a skill, which is a saved prompt you can call up again. Ask Claude to save the prompt under a name like drive-organize, and include your preferred folder names and file categories so later cleanups match your system. To run it, type "/" and select it. Users who still have the classic side panel click the shortcut icon below the prompt and save it as a shortcut instead.